**An extra domain check for sessions under `limited` networking**

Creating or updating a session involves one more validation when a Claude Managed Agents cloud environment (beta header `managed-agents-2026-04-01`) uses `limited` networking. The hosts that `web_search` or `web_fetch` permit through `allowed_domains` must fall within the hosts the environment permits. For example, the tool entry `docs.example.com` is within `["docs.example.com"]` or `["*.example.com"]` but not within `["example.com"]`, because an environment entry matches one exact host unless it starts with `*.`. The environment's list used for this comparison is `allowed_hosts`.